**`assignPhoneNumbersToCommonArea` and `unassignPhoneNumbersFromCommonArea`**

These two Zoom Phone API operations control which phone numbers belong to a common area. `assignPhoneNumbersToCommonArea` is a POST to the common area's `phone_numbers` path. `unassignPhoneNumbersFromCommonArea` is a DELETE to the same path extended with `{phoneNumberId}`. Both are listed under the Common Areas tag in the Phone endpoint inventory of the partner-built Zoom plugin in Anthropic's knowledge-work-plugins repository.

```
POST   /phone/common_areas/{commonAreaId}/phone_numbers
DELETE /phone/common_areas/{commonAreaId}/phone_numbers/{phoneNumberId}
```